**What Resumable Messages is and where it runs**

Resumable Messages is a beta Claude Platform feature that resumes an unfinished turn, and each developer decides whether to use it. Its beta header is `resumption-2026-10-08`. The beta is offered on the Claude API, Amazon Bedrock, Amazon Bedrock (bedrock-runtime), Claude Platform on AWS, Claude Models on Google Cloud (both Anthropic managed and Google managed) and Microsoft Foundry. Neither Bedrock option is available in AWS GovCloud, and bedrock-runtime supports it through InvokeModel only, not Converse. Supported models include `claude-opus-5-6`, `claude-sonnet-5-6`, `claude-haiku-5-5` and `claude-opus-4-8`.